**`/usr/bin/ssh` and macOS local network access in Claude Desktop**

`/usr/bin/ssh` makes the connection for Claude Desktop 2.9939.2 or later when macOS denies the first `ssh` on the user's `PATH` access to the local network and `sshClientPath`, the setting that pins an `ssh` program, is unset. The denial can happen to an `ssh` that isn't Apple's. The SSH remote session then uses the authentication and `ssh_config` support of `/usr/bin/ssh`. If the first `ssh` is a script, the script doesn't run for that connection.